**Self-check quiz: interpreting the numbers on a budgeted Managed Agents session**

These questions cover session budgets, the hard spend caps in Claude Managed Agents (beta). The cap is `max_list_cost`, and the spend reported on the session and its events is `list_cost`. Both are in US cents.

**1. Your organization has negotiated discounts. Does a `"1000"` cap let the session run until you owe $10?**
No. The budget is compared with list cost, the running total of all the session's consumption priced at public list rates. Contracted prices play no part, so the session pauses when the list-price total reaches $10, and the amount you are billed might be lower.

**2. A session capped at `"50"` paused with `list_cost` reading `"53"`. Should you report a billing error?**
No. The request that crossed the cap was admitted while the total was still below it, and it was allowed to finish. Model spend beyond the cap is limited to the cost of one model request for each thread. The tool calls in that response also run, and their web searches and running time are added.

**3. Is the reported `list_cost` the exact figure that the platform enforces?**
Not quite. Reports are rounded to the nearest whole cent, while enforcement works from the unrounded total. The gap is at most half a cent in either direction.

**4. A thread's `session.thread_status_idle` event says `end_turn`. Can you conclude that the budget was not reached?**
No. When a thread's last request finishes its turn and also crosses the cap, the thread reports `end_turn` while the session reports `budget_reached`. The session-level `stop_reason` is the value to trust.